**Pointing a Managed Agents session at an open-source project**

Lena volunteers for an open-source mapping library and wants an agent to triage its code from her PHP script. The repository is public on GitHub, yet she has been creating an access token just to attach it to each session.

Version 0.48.0 of the Anthropic PHP SDK (2026-09-10) removed that step. It added support for mounting public GitHub repositories in Managed Agents sessions without an `authorization_token`. After upgrading, she leaves that field out when she mounts the library. The change covers public repositories only.

The release had two more items that affect her agent. It added auto mode tool permissions for Managed Agents. It also added the `content_too_large` error code for the web_fetch tool, so her error handling can recognize oversized content by that code when a fetch fails.